**Fitting several videos into one parent window (Zoom Video SDK, Windows)**

Five videos produce three columns and two rows under the formula in the Zoom plugin's Windows rendering example. The column count is the square root of the video count rounded up, and the row count is the video count divided by the columns, also rounded up. Both the self window and the remote windows are counted, and nothing is laid out when there are none. The client rectangle from `GetClientRect` is split evenly:

```cpp
int cellWidth = (parentRect.right - parentRect.left) / cols;
int cellHeight = (parentRect.bottom - parentRect.top) / rows;
```

This calculation is performed by `VideoCanvasManager::UpdateLayout()`.